# Worked Example: Preparing `process_data` for Tool Use with Claude

Suppose a developer building on Amazon Bedrock has written a Python function that Claude should be able to use as a tool:

```python
def process_data(ids, profile, primary_id, value):
    pass
```

With the function in place, the developer turns to its JSON schema, the description that tells Claude what arguments the function expects and how to use it properly. The work begins with sample data.

First, every keyword argument gets a sample value in a dictionary. Here "ids" is a list containing 1, "profile" has "active" set to `True`, "primary_id" is "abc" and "value" is 20:

```python
{
    "ids": [1],
    "profile": {"active": True},
    "primary_id": "abc",
    "value": 20
}
```

Next, the dictionary is rewritten as JSON so that a schema can be generated from it. In this sample only one value changes. Python capitalizes `True`, while JSON writes `true`:

```json
{
    "ids": [1],
    "profile": {"active": true},
    "primary_id": "abc",
    "value": 20
}
```

After an online converter has turned this JSON into a schema, each property still needs a description. Names such as `value` and `primary_id` say little on their own. A developer who is stuck at this point can paste the function into Claude and ask it to write the descriptions, both for the tool and for its properties.